**Cloud Storage rules in Claude Tag's credential-minting block**

The credential-minting block, which is the **Block requests that mint new credentials** setting on a Claude Tag federated Google Cloud identity, refuses Cloud Storage JSON API requests that create HMAC keys or that use `POST`, `PUT`, or `PATCH` on IAM or ACL settings. It also refuses Cloud Storage requests with a query parameter whose name contains `action`, which includes XML API requests for HMAC keys. Use the JSON API to list, update, or delete HMAC keys. This is current behavior and may change.